**Carrying earlier thinking through a model gateway in self-hosted Claude Managed Agents**

When a self-hosted Claude Managed Agents server sends model calls through a gateway that you run, the gateway sits in the path of every request and reply. Two parts of a Claude API request let models keep their earlier thinking: the `anthropic-beta` header and the `thinking.block_binding` request field. The gateway has to forward both, and it has to forward the header whole.

A server setting enters the picture with the `anthropic-messages` format. That format, selected together with `inference.provider: gateway`, serves a gateway that accepts Claude API requests but departs from the simple case in one of three ways: its tokens are short-lived, its credential belongs in another header, or its model IDs are its own. The `url` is then the full Messages route, such as `"https://llm-gateway.example.com/v1/messages"`, and contains no `{model}`. To retain earlier thinking under this format, proceed in order:

1. Check that the gateway passes along `anthropic-beta` and `thinking.block_binding`. If it doesn't, turns can fail.
2. Set `inference.thinking_binding` to `true`.

Thinking is one of three gateway behaviors to configure before the servers are restarted. The second is streaming: replies must be passed on as they arrive, because long replies can otherwise fail. The third is caching, where the allowance depends on the provider:

| Provider | `cache_control` breakpoints the gateway may add |
| --- | --- |
| Default (`anthropic`) | None |
| `gateway` | At most one |

A gateway that adds more than its allowance can cause some turns to fail.